**Q: What are the "TODO: confirm with owner" comments in the business-pulse thresholds? Leftover dev notes?**

No, they have a job. In `thresholds.md`, the reference file of the business-pulse skill in Anthropic's Small Business plugin, any threshold marked `# TODO: confirm with owner` is meant to trigger a note at the top of the first pulse output, so the owner knows that value needs tuning. The green line for cash runway carries this marker:

```
- 🟢 ≥ 6 months  # TODO: confirm with owner
```

Pipeline coverage has a similar one, `# TODO: confirm target with owner`, because the ratio depends on the business's monthly revenue target.